Does upload screening on claude.ai work differently for a Claude Enterprise organization depending on its data arrangements? For two of them the answer is no. Details of a covered upload go to the AI security server for an allow or deny decision in the same way under the Inference hooks file checks beta, whether or not the organization uses zero data retention or customer-managed keys.